The revenue verification checks in Anthropic's initiating-coverage skill are three tests that Claude applies during Step 2 (Model Revenue) of Task 2, Financial Modeling. The first is a reconciliation: "Revenue by product total = Revenue by geography total = Total revenue". The second is that all percentages sum to 100%. The third is that growth rates are calculated correctly. The skill belongs to the equity-research plugin in the `anthropics/financial-services` repository on GitHub.